An IT administrator who wants employees to reach Claude models through Google Cloud's Agent Platform (previously named Vertex AI) from a desktop app deploys Claude Desktop on 3P. Before configuring it, the administrator picks an authentication approach. That choice turns on two things: do the users hold Google identities, and must Cloud Audit Logs show which user made each request? The options include a service-account key, in-app Google sign-in, in-app Workforce Identity sign-in, a credential helper, and, for organizations with their own LLM proxy, the gateway provider.